The `"tool_call"` frame type in Inference hooks, a Claude Enterprise feature, departs from the prompt frame on three points. Its `type` is `"tool_call"`. Its `messages` array holds just the `assistant` message Claude has produced, made of any `text` blocks and one `tool_use` block per listed call, in the model's order; prior turns are absent because the preceding prompt frame delivered them. Finally, every `tool_use` block has a `tool_info` object saying who runs or provides the tool. Take the final entry of `messages`, since the protocol may later place earlier messages ahead of it.